Output tokens in a Claude API response include all of the thinking, meaning the complete reasoning that Claude did before answering. What you can read is less than that, because the response carries only a summary of the thinking or no thinking text at all. The output count can therefore be higher than the visible text suggests. For the thinking portion of that count, read this field:

```text
usage.output_tokens_details.thinking_tokens
```